**Q: I couldn't find a slash command for Leave Tracker in Claude for Legal. I'm guessing that's because it runs on a schedule?**

That's correct. Leave Tracker is listed as a scheduled agent in the `employment-legal` plugin of Anthropic's Claude for Legal repository, with no slash command of its own. It monitors open employee leaves, with deadlines and decision-point alerts. The deadlines it covers are FMLA (Family and Medical Leave Act), CFRA (California Family Rights Act), PFL (paid family leave) and ADA (Americans with Disabilities Act). Like other output from the Claude for Legal plugins, its deadlines and alerts are drafts for attorney review, not legal advice or a legal conclusion.